`pulseaudio --start --exit-idle-time=-1` is the command that the Zoom plugin's `meeting-sdk/linux` skill (anthropics/knowledge-work-plugins) uses to start PulseAudio for headless bots built on the Zoom Meeting SDK for Linux. Two `pactl` commands follow it. Each one loads `module-null-sink` to create a virtual audio device, the first named `virtual_speaker` and the second named `virtual_mic`.

```bash
pulseaudio --start --exit-idle-time=-1
pactl load-module module-null-sink sink_name=virtual_speaker
pactl load-module module-null-sink sink_name=virtual_mic
```